More than 15 billion data points and 60+ years of market intelligence: these are the figures given for what IDC's research library is built from. They appear in the Claude marketplace listing for the connector that links Claude to that library. The connector is IDC Quanta, and the same listing labels it "the technology intelligence fabric for AI-enabled enterprises".